**`memories.delete` and dreaming sessions: two ways to shrink stored memory**

The memory delete endpoint, `DELETE /v1/memory_stores/{memory_store_id}/memories/{memory_id}`, prunes a Claude Managed Agents memory store (beta) by removing a stale or redundant memory. TypeScript exposes it as `client.beta.memoryStores.memories.delete()`, while Go and C# use `client.Beta.MemoryStores.Memories.Delete()`. The alternative is a dreaming session, which consolidates fragmented content into a separate new output store and does not modify the original. Both are meant to be used before the store reaches 10,000 memories, the point at which writes to new memories begin to fail.